Kenji, a new hire on an integrations team, is reading through the Zoom plugin for Claude. In the skill that picks a Zoom product for a use case, he wants to know where to look when a placeholder is unfamiliar, how to see which tools are hooked up, and which other skills sit near this one.

The skill, plan-zoom-product, gives both pointers. A note at its top reads: "If you see unfamiliar placeholders or need to check which tools are connected, see [CONNECTORS.md]." That file is the place for his first two questions.

For the third, the Related Skills list at the end names three skills:

- `start`
- `choose-zoom-approach`
- `design-mcp-workflow`

The plugin's README describes the first as `/start`, a workflow that begins with a Zoom app idea and routes the user to the right product and build path.